**Picking an interface before a Claude product launches**

Consider a product that is about to serve real users and will read PDFs, return citations, use thinking, or cache prompts. Anthropic's recommendation for that kind of work is the native Claude API, where the complete set of features is offered. Reaching Claude from an OpenAI SDK is possible as well, but that route, called the OpenAI SDK compatibility layer, exists mainly to test models and compare their capabilities. In most use cases it is not regarded as ready for production or suited to long-term use.